**Q: I remember that with thinking enabled, sending Claude a normal user message strips the old thinking and breaks the cache. Still true?**

That depends on the model. The following keep previous-turn thinking blocks by default: Claude Fable 5, 5.1 and 5.2; Claude Mythos 5, 5.1 and 5.2; Mythos Preview; Opus 4.5 and later, including Claude Opus 5.6; Sonnet 4.6 and later; and Claude Haiku 5.5.

On these, a regular user message, meaning one that isn't a tool result, leaves the Claude API's messages cache valid while thinking is enabled. The stripping you remember applies to earlier Opus and Sonnet models and to Haiku models through Haiku 4.5. Switching thinking on or off between requests is a different matter and invalidates the messages cache on every model.